**Check the stored type before sending a partial delegation update**

The same request can be merged into one agent's delegation settings and overwrite another agent's settings completely. In the Claude Managed Agents beta, the difference comes from what each agent already stores. Merging needs agreement on both sides: the saved `multiagent` block and the incoming one must each have the type `multiagent_20261001`. As soon as either of them has the `coordinator` type, the incoming block takes the place of the entire saved one.